Panic sets in when the very first comparison for a homework-help app on Claude Sonnet 5.5 reads `MISMATCH`. The developer assumes earlier reasoning was lost between request one and request two.

Before concluding that, she should read a second line of the `prefix_diff.py` output, the script that diffs consecutive Claude API requests:

```text
replayed thinking blocks in the later request: N
```

Preserved thinking checks `thinking` blocks that are sent back against the conversation that produced them. If N is 0, the later request carried no such block, so nothing was checked and the pair proves nothing about preserved thinking. This holds for `MATCH` just as much as for `MISMATCH`.

A zero is common for the first pair of every conversation and for applications that strip thinking before resending. Evidence comes from pairs where N is above zero, so she moves on to later turns in the capture.